Devon, a security analyst, wants letter keys to jump to the top and bottom of the strip of mod controls over his Claude Code prompt. He looked through the `abovePrompt:` actions and found no scrolling among them.

The strip is the band above the prompt, and it borrows the scroll actions of panes, the areas that mods draw. The `AbovePrompt` context, active when the band or a button in it has keyboard focus, binds Up, Down, PageUp, PageDown, Home and End to `pane:scrollUp`, `pane:scrollDown`, `pane:pageUp`, `pane:pageDown`, `pane:top` and `pane:bottom`.

To change one of those keys for the band, he binds the scroll action in an `AbovePrompt` block. Running `/keybindings` opens `~/.claude/keybindings.json`, where he adds:

```json
{
  "bindings": [
    {
      "context": "AbovePrompt",
      "bindings": {
        "g": "pane:top",
        "e": "pane:bottom"
      }
    }
  ]
}
```